**Q: I just ran the entity tracker setup in the corporate-legal plugin. Where does it put the results?**

The last step of the initialise mode in the entity-compliance skill, part of the corporate-legal plugin in anthropics/claude-for-legal, tells Claude to generate a YAML file at this path:

```
~/.claude/plugins/config/claude-for-legal/corporate-legal/entities/compliance-tracker.yaml
```

That file holds all of your entities together with their calculated filing requirements. It is the tracker that the skill's other modes read and write, and it is a file you own. The skill warns that state requirements and due dates can change, so confirm deadlines with your registered agent or the relevant Secretary of State before relying on them.